On his first day with Claude for Government, a records clerk signed in to a website and spent several minutes hunting for a box where he could type a question to Claude. There was none, because he was in the Claude for Government web portal, which is not where conversations with Claude happen. The web portal is opened in a browser at the agency's Claude for Government address followed by `/gateway`, and for someone like the clerk it holds account details, usage limits, and active sessions. To work with Claude itself, he needs a Claude app such as Claude Desktop. He can keep the `/gateway` address for checking his account and open Claude Desktop when he wants help with a task.